Claude Code falls back to its default permission mode when a workflow step runs on too old a model, the CLAUDE.md of anthropics/claude-agent-sdk-typescript warns. That matters because the repository's steps that run the Claude Code action are meant to be in auto permission mode, requested with `--permission-mode auto`. To avoid the fallback, the file says to use `claude-opus-4-6` or a newer model.